To publish a whole folder as a Claude skill without writing a block per file, a Terraform configuration can loop over the folder's files. One condition applies: the folder has to be named the same as the `name` in its `SKILL.md`, so for the example folder `runbooks` its name must match the one in `runbooks/SKILL.md`. The Anthropic Terraform provider documents this loop as a `dynamic "file"` block driven by `fileset`, placed inside an `anthropic_beta_skill` resource.

```terraform
dynamic "file" {
  for_each = fileset(path.module, "runbooks/**")
  content {
    path   = file.value
    source = "${path.module}/${file.value}"
  }
}
```